A bike shop's repair-quote assistant has a parts-stock function that runs on the shop's server. In one reply, Claude requested a stock check and also asked the stronger model about a frame compatibility issue, but only the question appeared, with no answer.

This is normal for Claude's advisor tool (Messages API beta, header `advisor-tool-2026-03-01`), where an executor model consults an advisor model server-side. When the executor calls a client tool in the same turn, the response ends with `stop_reason: "tool_use"` and the advisor's `server_tool_use` block stays pending.

The shop's code follows its usual tool loop. It appends the assistant content unchanged, runs the stock check, and sends the `tool_result` block for that function's `tool_use` block. The advisor tool must remain in `tools`, because the pending call needs its definition. The advisor call then runs at the start of that next request, and the executor continues from there.